`email_hash` and `name_hash`, both inside `external_user_details` on a Claude Platform user profile, hold hashes that you compute with a function of your choosing. Anthropic uses them to see which of your user profiles, each representing one end customer, have a name or email address in common. A match occurs only between values computed in the same way. Apply one function across all user profiles, and treat case and whitespace identically each time.